Matching on tool names has to cover two patterns in Anthropic's small-business plugin, since one product can be registered both on the owner's account and under the plugin's name. Tools from the owner's own connector are named `mcp__<Server>__<tool>`. Those scoped to the plugin carry a longer prefix, `mcp__plugin_small-business_<server>__<tool>`. The requirement to handle both is the last of six ordered registration rules in `shared/connector-neutrality.md`.